**Unanswered tool calls: answer some, delete others**

A tokenless, unfinished Claude turn may contain tool calls with no result, and the treatment varies by block type. Calls in `tool_use` blocks are answered: the new `user` message opens with one `tool_result` per call. Calls in `mcp_tool_use` and `server_tool_use` blocks that lack a result are deleted. Neither step applies to skipped calls. Following a refusal, the results must be error results and the calls must stay unexecuted. This cleanup is part of preparing a turn for a new message in Resumable Messages, a beta feature.